Aiko, a freelance developer, has installed every library her Linux video project needs. She has the name of the session she wants to enter and the two credentials for her developer kit, and she assumes the session name is enough to get in.

The name alone will not do. The Session Join Pattern guide in the partner-built Zoom plugin, from Anthropic's knowledge-work-plugins repository, flags this point about the Zoom Video SDK in bold: "**CRITICAL**: You need a JWT token to join sessions. Generate from your SDK credentials."

A JWT is a signed token, and the credentials are the SDK key and the SDK secret. In the guide's examples the key goes into the token's payload and the secret signs it. Aiko can use either the Python or the Node.js generator. The Python call looks like this:

```python
jwt_token = generate_video_sdk_jwt(SDK_KEY, SDK_SECRET, SESSION_NAME, role_type=1)
```